At a publishing house, Elena installs Claude Desktop versions herself and wants every open copy to switch to a new build within about one working day, even on busy editors' machines.

The managed-configuration key `installedUpdateEnforcementHours` ("Installed-update enforcement window", since version 3.6556.1) sets the hours before Claude restarts for a newer version installed while it was open. It takes an integer from 1 to 72 and applies only while `disableAutoUpdates` is on and the restart is on through `installedUpdateEnforcementEnabled`.

Left unset, the wait is 72 hours and then until the device is idle, meaning 10 minutes without input. Any number skips the idle wait, so Elena sets 8. Only time with the app open and the device awake counts toward those hours, and the restart still waits while Claude is mid-task on the device.